Every time Gareth adjusts the settings for his local inventory server, he quits Claude Desktop and launches it again so that the change takes effect. He does this a dozen times an afternoon while debugging the stock-level widget that his tool displays.

Claude Desktop can pick up those edits without the relaunch. After editing `claude_desktop_config.json`, where his locally running MCP (Model Context Protocol) server is set up, Gareth opens the **Developer** menu and selects **Reload MCP Configuration**. The changes are applied without restarting Claude Desktop.

The **Developer** menu is only in the menu bar once Developer Mode is enabled. If he doesn't see it, he opens **Help > Troubleshooting** and clicks **Enable Developer Mode**, and the menu appears.